Task budgets sit on the beta side of the Claude API, so a C# program that wants one imports `Anthropic.Models.Beta.Messages` and calls `client.Beta.Messages.*`. The Anthropic C# SDK expresses the budget with two nested objects. The inner object is the budget, assigned as `TaskBudget = new BetaTokenTaskBudget { ... }`. The outer object that owns the `TaskBudget` property is a `BetaOutputConfig`.